**Balancing `CreateMessageRequest.messages` in MCP sampling**

`CreateMessageRequest.messages`, the message list of a `sampling/createMessage` request, MUST be balanced under SEP-1577, a Model Context Protocol (MCP) proposal created on 2025-09-30. Any "assistant" message holding a `ToolUseContent` with an `id` needs a "user" message holding a `ToolResultContent` that references the same id. The proposal notes that this is a requirement for Claude API implementation, where parallel tool calls must all be responded to in one go. The current MCP specification supersedes this historical record.